Claude's final message says the ticket was filed, but Ruth, who owns the helpdesk plugin for Claude Code, suspects it sometimes sends a priority such as "urgent" that the tracker doesn't offer. She has been reading transcripts to catch it.

In `claude plugin eval` (Claude Code v2.1.269 or later), the Markdown mock that replaces an MCP tool can guard its input with an `expect:` block in the frontmatter:

```markdown
---
expect:
  title: string
  priority: [low, medium, high]
---

Created issue #4821: {{input.title}}
```

If a call violates the block, the run aborts with score 0 and records why, so the case asserts what the plugin asked the server to do. To grade the calls themselves, Ruth points a grader, one of the case's pass/fail checks, at `target: mock_calls`.